When AI produces code at large scale, checking it for security vulnerabilities, architectural consistency and quality issues can exceed what people can manage, so organizations are expected to assign that review to AI agents. Teams would keep quality and velocity together by letting systems do routine verification while sending genuinely novel situations, boundary cases and strategic decisions to humans. Anthropic's 2026 Agentic Coding Trends Report predicts this shift toward reviewing what matters and says agentic quality control will become standard.